**Input-token billing for thinking blocks on a model switch**

Input-token billing on a mid-conversation model switch tracks whether the replayed `thinking` blocks are actually used. Upgrading to Claude Fable 5.1 from Claude Opus 5 or Claude Fable 5 feeds the older blocks to the model, so they count in input tokens. Downgrading from Claude Fable 5.1 to Claude Opus 5 or Claude Fable 5 works differently: the older model cannot read Claude Fable 5.1's blocks, the Claude API omits them from that call, and the dropped tokens are not billed.